**Telling Claude in Slack how the brand writes**

To get sentence-case headlines, the correct split between "sign up" and "signup", and no use of the word "platform" for the product, a marketing team can state those rules to @Claude in its Slack channel:

```text
@Claude remember for this channel: headlines use sentence case, "sign up" is the verb and "signup" is the noun, and the product is never called a platform.
```

Because the message begins with "remember for this channel", Claude Tag puts the rules in channel memory, the saved entries that apply across the channel. Short entries like this one are the right size, since long ones crowd out the rest.